**I remember that copying big chunks from Claude Code inside GNU screen dumped base64 junk into my window. I still keep selections short. Is that necessary?**

Not on v2.1.219 or later. When you select text with the mouse in Claude Code's fullscreen rendering (a research preview) inside GNU screen, long selections get copied to the clipboard too.

What you remember happened before v2.1.219: copying a selection longer than roughly 570 characters caused GNU screen to print base64 text into the window instead. If you still see that, check whether your Claude Code version is older than v2.1.219. The toast that Claude Code prints after each copy tells you which path it used to reach the clipboard.